Code that calls `claude-opus-4-5-20251101`, `claude-opus-4-6`, `claude-opus-4-7` or `claude-opus-4-8` can send a JSON schema with a request and have the response follow it. The same option exists for `claude-opus-5`, `claude-opus-5-5` and `claude-opus-5-6`. All seven of these Claude Opus models support the Claude API feature that does this, structured outputs, which also suits answers that need the format of an API response.